**Q: When did Claude get the ability to look things up online through Anthropic's API?**

Anthropic introduced web search on the Anthropic API on May 7, 2025. The company described it as "a new tool that gives Claude access to current information from across the web." The purpose was to let developers build Claude-powered applications and agents that deliver up-to-date insights, adding current, real-world data to the knowledge Claude already has. Answers drawn from the web come with citations. At launch the tool worked with Claude 3.7 Sonnet, the upgraded Claude 3.5 Sonnet, and Claude 3.5 Haiku.